`ant @completion <shell>` generates a shell completion script for the `ant` CLI, the Claude API's command-line tool. Scripts ship for bash, zsh, fish and PowerShell. For the first three, the output is redirected to a file:

```bash
# bash
ant @completion bash > /etc/bash_completion.d/ant
# fish
ant @completion fish > ~/.config/fish/completions/ant.fish
# zsh
ant @completion zsh > "${fpath[1]}/_ant"
```

With zsh, one more step follows: restart the shell or run `autoload -U compinit && compinit`.